**Is there something I can plug into Claude so it can search the web and pull data off pages in real time? Someone mentioned "Nimble" but I don't know what that is.**

Nimble fits that description. It is a connector, meaning an add-on that gives Claude extra tools, and it is listed in the Claude marketplace on claude.com. The listing sums it up as "Real-time web search & extraction for AI agents." To use it, open the Nimble listing page, which has an "Add to Claude" link for adding the connector. Its tools cover both halves of what you asked about, since they include nimble_search and nimble_extract.